**Q: Since setting `CLAUDE_CODE_DISABLE_NONSTREAMING_FALLBACK`, I've started seeing `Content block not found` and `Stream event unreadable` in Claude Code. Is there a connection?**

There is. When a dropped, duplicated or damaged stream event arrives before anything in the response has completed, Claude Code normally re-sends the request without streaming. That variable turns the fallback off, so the turn ends with an error that depends on what went wrong:

- A dropped event gives `API Error: Content block not found`.
- A duplicated event gives `API Error: Content block already closed`.
- A damaged event gives `API Error: Stream event unreadable` or the parser's raw error.

With the fallback left on, Claude Code makes the non-streaming attempt instead.